**Q: I saw BambooHR listed in the Claude marketplace. What does connecting it actually do?**

The BambooHR listing, at claude.com/marketplace/plugins/bamboohr, connects a BambooHR account to Claude so that Claude can work with HR data during a conversation. It covers five areas: looking up employee records, managing time off, running HR reports, tracking hiring, and keeping goals moving. The listing's one-line summary reads "Look up employees, check time off, run reports, and manage goals and hiring." You start from the listing's "Add to Claude" button. Once connected, each request runs as the BambooHR user who made the connection, with that account's access.